# Values and impact in Optimization Function Selection

Scientists judge one another's work by different standards. The Optimization Function Selection skill, found in the bio-research plugin of Anthropic's knowledge-work-plugins repository, builds several of its key principles on this observation. Its subject is the optimization function, the framework of two axes by which a project's impact is assessed.

The starting claim is that value is in the eye of a belief system. Two pieces of advice follow. A scientist should make their own belief system explicit, and should lead with their metric, because it is unsafe to assume that others share the same framework. The skill extends this to language under the heading "Align Communication": the words a scientist chooses should themselves signal the framework by which the work is to be judged.

Another group of principles concerns effort and method. The skill treats irrelevance and non-use as default states, the first for new discoveries and the second for new technologies, and tells scientists to work actively against them. For estimating impact it favors comparison over absolute judgment. The principle is titled "Compare, Don't Absolute," and its reasoning is that even a rough comparison is better than ignoring impact.

The final principle turns to the scientist as a person. A project should match the values of the one pursuing it, since, in the skill's words, "Life is too short for misaligned work." The skill's closing reminder takes the same view: impact assessment "isn't about ego" and serves to ensure that the work matters in the way the scientist wants it to matter.